`permission_mode="plan"` is the `ClaudeAgentOptions` setting that turns on plan mode in the Claude Agent SDK for Python. An agent started with it works out a detailed plan for the request it receives, but it does not execute any of the actions in that plan. Once the plan has been created, the agent stops.

```python
from claude_agent_sdk import ClaudeAgentOptions

options = ClaudeAgentOptions(
    model="claude-opus-5-5",
    permission_mode="plan",
)
```